**I figured MessageDelta was where the streamed text lives, since it has "delta" in the name. What do the three Message events in a Claude stream really mean?**

MessageDelta doesn't hold the text chunks. In a Claude API stream, the three message-level events mark stages in the life of the message:

- **MessageStart** signals that a new message is being sent.
- **MessageDelta** signals that the current message is complete.
- **MessageStop** marks the end of information about the current message.

MessageStart is the first event type you receive, while MessageDelta and MessageStop are the last two. The generated text you were looking for arrives between them, in the ContentBlockDelta events.